**Q: Parsing the Create Agent response in Managed Agents. Do I key toolset configs on `type` or on `name`?**

Either works, since the two fields hold the same value. In the agent object that `POST /v1/agents` returns (a beta endpoint, header `anthropic-beta: managed-agents-2026-04-01`), each entry in the `configs` array of an `agent_toolset_20260401` toolset has a `type` and a `name` that both equal the tool's name. The grep config, for instance, has `type: "grep"` and `name: "grep"`, and the `write` and `glob` configs follow the same pattern.

Every such entry also carries a boolean `enabled` and a `permission_policy`, the permission policy for tool execution. This fragment leaves out the `permission_policy` field:

```json
{
  "type": "glob",
  "name": "glob",
  "enabled": true
}
```